**Q: A 404 from an MCP server means I've got the wrong URL or an old server, doesn't it?**

Not always, so read the body. In revision 2026-07-28 of the Model Context Protocol (MCP) Streamable HTTP transport, a server that does not implement the RPC method you requested MUST respond with `404 Not Found` and a JSON-RPC error with code `-32601` (`Method not found`). In that case you reached the MCP endpoint, and the server simply lacks the method.

A `404` can also come from a legacy server using the HTTP+SSE transport (protocol version 2024-11-05) that does not host the modern MCP endpoint. The JSON-RPC error body with `-32601` is what distinguishes the missing-method case from that legacy one.